Four terminal windows, four Claude Code sessions, and they all look alike. Hana, a freelance web developer, has twice typed instructions for the bakery's site into the session meant for the dental clinic. She now keeps a scrap of paper listing which window is which.

Two additions in Claude Code 2.1.75, released on March 13, 2026, help her tell the sessions apart. The release added the `/color` command for all users, which sets a color for the prompt bar of the session. It also began displaying the session name on the prompt bar when `/rename` is used. Hana can run `/rename` in each window to label it with the client and `/color` to give each one its own shade, so the prompt bar shows both cues where she types.